# Host AWS profile sign-in for Claude Desktop SSH remote sessions

An SSH remote session in Claude Desktop connects to an SSH host, where the Claude Code engine runs. On Amazon Bedrock, that engine can sign in to AWS with an AWS profile kept on the host. Users can also resume a Claude Code session that is saved on the host. Signing in with the host's profile has two requirements: Claude Desktop 7.37095.0 or later, and a host that runs Linux or macOS.